**My two-day-old list token for Compliance API local sessions was accepted without complaint. So I can resume from it after a retention overrides 503?**

Acceptance doesn't make it safe. A list page token older than 24 hours still works, but the API re-evaluates it against the current retention boundary, so a parked walk can skip sessions.

After the list endpoint returns "The local-sessions index cannot currently evaluate retention overrides for this page. Try again later.", you have two options:

1. Retry later and start the listing over with no `page` parameter.
2. Narrow the `created_at` window until the request succeeds, then export the range you skipped separately on a later run.

The second option lets you collect the sessions outside the affected range now. Keep a record of the skipped range so that the later run covers it.